**Contents of the `connectors` list**

`connectors`, under `/v1/organizations`, is the Connectors API resource for a Claude Enterprise organization's connectors, counting any that Anthropic added. A `GET` shows three things about each: whether it's on, which tools it restricts, and who added it. Role permissions are separate, with `GET /v1/organizations/connectors/{connector_id}/rbac_roles` stating what each custom role allows on one connector. Whenever an entry in this API names a member, the user ID, name and email address come with it. The API is in beta, requires `anthropic-beta: ce-connectors-2026-09-16`, and excludes organizations with HIPAA readiness enabled.